`.mcp.json` at the root of a Claude Code plugin declares the plugin's MCP servers. An MCP server gives Claude tools from an external system. The declaration below starts a local server from a script inside the plugin, and in a plugin called `my-plugin` it appears in `/mcp` as `plugin:my-plugin:db`:

```json
{
  "mcpServers": {
    "db": {
      "command": "node",
      "args": ["${CLAUDE_PLUGIN_ROOT}/server.js"]
    }
  }
}
```